# Capability matrix: conditions that a correct request can't overcome

A well-formed request with the right key can still fail on the Claude Tag API, a beta for Claude Enterprise organizations. The table starts from the standing condition and shows what it blocks. A Bundle is the Claude Tag resource that holds repositories, plugins, credentials and domain entries, and codes appear in `error.details.error_code`.

| Condition | What fails | Response |
| --- | --- | --- |
| The organization has read-only access to this API | Changes | `403` `claude_tag_writes_not_enabled` |
| Restricted compliance configuration, such as zero data retention | Every `POST`, even one that only clears a value | `403` `compliance_configuration_restricted` |
| Customer-managed encryption key | Some requests can be refused | `403` `compliance_configuration_restricted` |
| Not enabled to run Claude's sessions in the cloud | Adding repositories or plugins; adding or updating credentials or domain entries | `403` `remote_sessions_not_enabled` |
| Data stored outside the US | The same additions and updates | `503`, every time |
| A GitHub organization in the Bundle blocks Claude's GitHub App | Repository requests | A `503` that doesn't clear |

## Using the table

The first five rows lead to the Anthropic account team. For the `403` rows, ask what your organization can change. For the fifth, ask whether your organization stores data outside the US.

Rows two and three share a code but differ in reach. A restricted compliance configuration stops all `POST` requests, yet `DELETE` requests still work, including removal of a channel while Claude is on in it.

For the last row, stop retrying and look for a block such as an IP allowlist. Contact support when a lasting `503` fits neither of the last two rows.